"CRM that remembers everything and works for you" is the line that one plugin listing in the Claude marketplace uses to describe its product. CRM stands for customer relationship management, and the product behind the tagline is Lightfield. Its marketplace page offers an Add to Claude option for people who want to work with their Lightfield records through Claude.